Federation issuer is Claude Platform's term for an OIDC identity provider that has been registered with an organization for Workload Identity Federation (WIF). Each issuer receives an ID that starts with `fdis_`. Creating one through the Admin API involves three inputs: `name` labels the issuer, `issuer_url` gives the provider's issuer address, and `jwks` tells Anthropic how to fetch the signing keys the provider uses. The request needs an OAuth access token with the `org:admin` scope, because Admin API keys do not work on WIF endpoints.